A bookkeeper named Tomás gets financial figures back from a model as loose paragraphs and retypes them before he can compare years. He wants fixed columns with the units intact.

The fix is to state the layout in the extraction prompt, as the Claude Cookbook recipe "Using Haiku as a sub-agent" does. Its Python code sends PDF page images to Claude Haiku 5.5 through the Claude API, and the prompt asks for tables with the columns Metric, Current Quarter, Prior-Year Quarter, $ Change and % Change, with figures kept exactly as reported. In the sample output, Claude Haiku 5.5 produced such Markdown tables, labelling the first column by metric, category or segment, keeping units and period labels, and putting decreases in parentheses:

```markdown
| Metric | Q4 FY23 (Sept 30, 2023) | Q4 FY22 (Sept 24, 2022) | $ Change | % Change |
|---|---|---|---|---|
| **Total Net Sales** | $89,498 million | $90,146 million | $(648) million | (0.7%) |
```